**Main model and subagents need not match**

In a Claude API workload where the task runs subagents, the model and effort that suit the main work are one question and those for the subagents are another. A speed comparison on an eval varies the second pair separately, using the procedure it applies to the first. What gets checked against the per-task cost limit is the complete configuration. In a measured latency search, this independent treatment is the subagent axis of the model, effort and thinking sweep.